**Q: Nightly export of `anthropic_access` events, querying only the last 24 hours. Good enough?**

That window can drop events. Access Transparency events, which record access to your covered Claude content by Anthropic personnel, reach the Compliance API Activity Feed within 2 business days of the access. The feed is not a real-time alerting channel for them, and they don't follow its usual 1-minute indexing lag: an event can become visible up to 2 business days after its `created_at`. Give scheduled exports and SIEM alerting a lookback that matches. When polling by `created_at` window, overlap consecutive windows by at least 2 business days for both `anthropic_access` and `cmek_preserve` events.